**Walkthrough: replacing an aging tunnel certificate with openssl**

Priya maintains a test deployment of MCP tunnels for Claude Platform (research preview) on one VM with Docker Compose. She installed it without programmatic access, so her server certificate was signed for 90 days by a CA that she generated and registered in the Claude Console. Watching the expiry date and renewing in time is her job as the operator, and the date is getting close.

She logs in and changes into `mcp-tunnel/`. The shell is new, so she sets `TUNNEL_DOMAIN` before anything else. She then builds a signing request from the existing server key and signs it with the existing CA, overwriting `data/tls.crt`:

```bash
export TUNNEL_DOMAIN=abcd1234.tunnel.anthropic.com
openssl req -new -key data/tls.key -out /tmp/server.csr \
  -subj "/CN=${TUNNEL_DOMAIN}"
openssl x509 -req -in /tmp/server.csr \
  -CA data/ca.crt -CAkey data/ca.key -CAcreateserial \
  -out data/tls.crt -days 90 \
  -extfile data/tls.ext
```

Two steps that she might expect turn out to be unnecessary. The CA on file in the Console doesn't change, because the same CA signed the new certificate. A restart isn't needed either: the tunnel's proxy polls the path configured as `tls.cert_file` and reloads the certificate by itself, which is also true for deployments that use programmatic access.

To confirm the result end to end, Priya calls an upstream MCP server from Anthropic's side. Her proxy routes the `echo` subdomain to the sample MCP server, and the routed URL follows the pattern `https://echo.<your-tunnel-domain>/mcp`, so she uses `https://echo.abcd1234.tunnel.anthropic.com/mcp`.